**Q: My Anthropic Python client is set up with a custom tracer provider and content recording. If I call `client.with_options(open_telemetry={"conversation_id": "conv_42"})`, that key gets merged into my existing settings, correct?**

It does not merge. In the Anthropic Python SDK, `with_options(open_telemetry=...)` returns a copy of the client and replaces the entire `open_telemetry` option with the value you pass. A dict holding only `conversation_id` therefore leaves out the `tracer_provider` and `traces` settings that you configured for OpenTelemetry. To keep them, spread the current value into the new dict first and add your key afterward:

```python
scoped = client.with_options(
    open_telemetry={**client.open_telemetry, "conversation_id": "conv_42"}
)
```

Since the method returns a copy, make the request through `scoped`.